Tomás has been clicking around the table of seat counts for five minutes. He is an organization owner at a state library system, and he wants to bump one cataloguer up to a different level of access and also set up a new level for seasonal staff. Nothing in the table responds to his clicks, and he assumes his permissions are broken.

His permissions aren't the problem. The **Seats** page in Claude for Government is read-only: it reports, for each seat tier, how many seats the organization holds and how many are assigned. The two jobs Tomás has in mind live on other pages. To move the cataloguer onto a different seat tier, he uses the Users page. To create the tier for seasonal staff, or to edit a self-managed tier that already exists, he uses the Tiers page.